**`effort` tunes depth; `task_budget` tunes breadth**

`effort` determines how deeply Claude reasons about each step of its work. `task_budget`, in beta on the Messages API under `task-budgets-2026-03-13`, is an advisory token total that determines how much work Claude does across the agentic loop. The pair is complementary, and both can be sent together. This Python value, usable with Claude Opus 5.6, asks for high depth within a 40,000-token loop:

```python
output_config = {
    "effort": "high",
    "task_budget": {"type": "tokens", "total": 40000},
}
```